A data engineer starts work on a train with patchy wifi. Several of the external tool servers that her coding assistant relies on fail to come up, and one more is waiting for sign-in. Once she reaches the office, she does not want to retry each one separately.

These are MCP servers, the servers that supply additional tools to Claude Code. Claude Code 2.1.284 added a single command for retrying them in the interactive terminal:

```
/mcp reconnect all
```

The command retries, all at once, every MCP server that failed to connect or that needs authentication. Both kinds in her session are covered: the ones that the bad connection knocked out and the one awaiting sign-in. She types it at the prompt of her interactive terminal session.